A research lab's coordinator watches a limited budget. A postdoc wants to have Claude translate a dataset and train a model on it, and the coordinator asks to see the price before any money goes out.

The Adaption plugin for Claude, which manages datasets and fine-tuning on Adaption, allows for that. Every one of its tools that spends credits supports an estimate mode, so Claude can show the cost before anything launches. The operations that spend credits are adaptation, augmentation, translation, localization, generation and training.

In practice, the postdoc asks Claude for an estimate of the translation and passes the figure to the coordinator. Once it is approved, he asks for the real job. He can do the same before the training run, because training supports estimate mode as well.